**Don't trim the assistant turn when MCP servers are connected**

Chat applications often store only the reply text and rebuild history from it. With the Claude API's MCP connector (beta), the whole assistant message should be returned exactly as received, because that lets the API reuse the tool list it recorded rather than ask the remote Model Context Protocol server once more. The beta header has to stay constant as well: a conversation begun on `mcp-client-2026-09-15` continues on it, and likewise for `mcp-client-2026-11-21`. The record that gets reused lives in the message's `mcp_tool_listing` block.